**Q: Our database marks every Claude Managed Agents run as closed once the event loop exits. A teammate says that's wrong for runs that hit their spending cap. Who's right?**

Your teammate. A session that goes idle (`session.status_idle`) with the `stop_reason` `budget_reached` does make the client leave its loop, since every value other than `requires_action` is an exit. But `budget_reached` is not terminal, so the session can still continue.

Only two things resume it: changing the budget or removing the budget. Give these runs their own status, such as "waiting on budget", so that someone can decide whether to fund more work. When changing the amount, remember that it is expressed in cents: "500" means $5.